**I have a note in our code saying the Compliance API file download rejects IDs that begin with `claude_file_`. Is that a real restriction I need to filter for?**

No, it was a bug, and it's fixed. Until December 11, 2026, the Compliance API's generated-file download and metadata endpoints turned away IDs starting with `claude_file_`, returning a 400 with this message:

```
Invalid claude_gen_file_id format
```

Both endpoints now accept every ID that appears in a chat message's `generated_files` array, so there's nothing to filter out. The bug had a side effect worth knowing about: an export that ran while it was active could be missing files.